**Folder paths and user names in Claude Desktop requests**

Folder paths and a user name are among the session details that travel with every request when Claude Desktop 19.39161.1 or later runs a Claude tab session in **Manual** mode. The app describes the session this way in sessions where the inference provider reviews shell commands and the sub-agents Claude starts. For a deployment on Claude Platform on AWS, Anthropic is the operator of that provider, and the conversations that users have go to Anthropic.